Marta maintains an MCP server and found an old proposal that explains how choice lists with display labels are meant to work. She wants to treat it as her rulebook for the next release.

The document she found is SEP-1330, "Elicitation Enum Schema Improvements and Standards Compliance". It is a Standards Track proposal for the Model Context Protocol (MCP), created on 2025-08-11 by chughtapan, and its status is Final. It is kept as a historical record of the design as it was accepted, and protocol changes made after finalization do not appear in it.

SEP-1330 therefore helps Marta understand why the enum schemas were designed as they were. For the requirements that her server must meet, she should check the current MCP specification and its changelog, which are authoritative.